Document IDs for DC's Medicaid billing manuals had to come from cache because dc-medicaid.com answered with DNS SERVFAIL when it was crawled. What DHCF publishes amounts to roughly 15 MMIS billing manuals organized by provider type, plus DCMR Title 29 rulemakings hosted on dhcf.dc.gov. Lab has no manual of its own, and MTM brokers non-emergency medical transportation. Given the DNS failure, the fraud-detection skill in Anthropic's `anthropics/healthcare` repository classes the District of Columbia as browser-only in `STATES.md`.